The Systematic level in the example maturity model of Anthropic's code modernization playbook relies on established playbooks for common patterns. The two patterns named are batch-to-streaming and monolith decomposition. Automated testing ensures compatibility at this level, which is the third of four. The description closes with a statement of coverage: "Every subroutine documented, every dependency mapped."